A backend lead notices that Claude, while working in Claude Code, sometimes asks another model for input, and he wants to choose which model gives that answer for his team's repository.

The key for this is `advisorModel`. It picks which model answers when Claude asks the advisor tool. Its scope is any settings file: the user file `~/.claude/settings.json`, the project file `.claude/settings.json`, the local file `.claude/settings.local.json`, or the managed settings that an organization deploys. For one repository, he would add it to `.claude/settings.json`.

He should weigh one warning before building a team workflow on it. The advisor is deprecated, and it turns off starting in January 2027, so `advisorModel` configures a Claude Code feature with a limited remaining life.